A job that sends 2 million input tokens and receives 100,000 output tokens comes to $25 at base rates of $10 per million input tokens and $50 per million output tokens: $20 plus $5. Submitted through the Batch API, whose 50% discount covers input and output alike, the same job comes to $12.50. The rates in this calculation are those of Claude Mythos 5, Anthropic's verification-required model.